# Decision guide: how to distribute a finished Claude plugin

Once a Claude plugin (a folder bundling skills, MCP connectors, commands, and agents) works, there are three routes to its users: your organization, your own marketplace, or Anthropic's directory. The intended audience decides among them.

| Audience | Route | How it works |
|---|---|---|
| Members of your organization | Organization | On Team and Enterprise plans, an Owner makes the plugin available to members or installed by default |
| Anyone you give a URL to | Your own marketplace | List the plugin in a Git repository's `marketplace.json` |
| People browsing for plugins | Anthropic's directory | Submit from the developer portal at https://claude.ai/directory/manage |

**Choose the organization route for internal use.** It exists on Team and Enterprise plans and requires an Owner. The Owner has two settings to pick from: offer the plugin to members, or have it installed for them by default.

**Choose a marketplace when you'll share a link.** A marketplace is a Git repository whose `marketplace.json` file lists plugins. A person who has the URL can add it in claude.ai by opening their plugins page and selecting **Add > Add marketplace**. Claude Code users can add the same marketplace from the command line.

**Choose the directory when people should be able to find the plugin themselves.** A published plugin can be found and added on claude.ai by people on Free, Pro, Max, Ultra, Team, and Enterprise plans. The reach narrows on the other surfaces: adding a directory plugin in Cowork and using it in Claude Code are for paid plans only. A Free-plan user therefore gets the plugin on claude.ai alone.